The MCP App supersession election, in which copies of a widget in a Claude conversation compare keys so that only the newest stays active, covers only the copies that are currently loaded. Claude can unload a copy that is far out of view. Because of that, an older copy can become active again when the user scrolls back to it.